**A number mentioned only in chat cannot support a pick**

If latency is the reason one version of a Claude-powered app is preferred over another, latency must already appear in three places when the recommendation is given: the eval's result rows, the status table and the report. Recording comes first and the call comes second. The `/claude-api hillclimb` workflow applies this to every metric that informs the choice. The test is whether someone who never saw the conversation could confirm each figure by opening only the flow directory, which holds `report.html`, `narrative.md` and the `vN/` files.